A threaded reply in Zoom Meeting SDK chat is recognized by its thread ID. The Zoom plugin's Windows example applies two tests to that ID: the pointer must not be null, and its length measured with `wcslen` must be greater than zero. The condition is written `threadId && wcslen(threadId) > 0`. The ID itself comes from the message object `chatMsg`, through `GetThreadID()`:

```cpp
// Check if this is a threaded reply
const zchar_t* threadId = chatMsg->GetThreadID();
```